Members of a hiking club paste a trail-status link into a form, and an agent reports whether the trail is open. The volunteer building it wonders whether web access is all or nothing, since the agent never has to hunt for pages.

Web access in Claude Managed Agents is split across two tools of the prebuilt `agent_toolset_20260401`, each with its own switch. `web_search` is for finding pages, and `web_fetch` is for reading a URL's content. The club always supplies the link, so fetching is enough:

```json
{
  "type": "agent_toolset_20260401",
  "configs": [
    { "name": "web_fetch", "enabled": true },
    { "name": "web_search", "enabled": false }
  ]
}
```

An agent that had to discover new trail pages would need `web_search` enabled. If the park sites are known in advance, they go in `allowed_domains`, and under `limited` networking in the environment's `allowed_hosts` too.